**How far a fallback reaches: conversations, agents and Claude Fable 5**

A refusal from Claude Fable 5's safety classifiers, signalled by `stop_reason: "refusal"`, affects more than the one call that received it. The content that triggered the block remains in the conversation history. Sending the same request to Fable 5 again presents the classifier with the same material, and the request is refused a second time. The correct response has two parts: retry on the fallback model, Opus 4.8, and set a separate indicator that tells the application's router to stay on the fallback model for the remainder of that conversation.

Applications that use the Anthropic Python SDK's beta refusal-fallback middleware get this pinning from `BetaFallbackState`, an object in which the middleware records the model that accepted the request. It is created once and reused for each turn:

```python
from anthropic import Anthropic, BetaFallbackState, BetaRefusalFallbackMiddleware

client = Anthropic(
    middleware=[BetaRefusalFallbackMiddleware([{"model": "claude-opus-4-8"}])],
)
state = BetaFallbackState()  # created once, reused across turns

def ask(messages):
    with state:
        return client.beta.messages.create(
            model="claude-fable-5",
            max_tokens=1024,
            messages=messages,
        )
```

Because `state` lives outside `ask`, follow-up turns remain on the accepting model even though each call still names `claude-fable-5`.

A fallback thus extends forward through a conversation, but it does not spread sideways to other agents. Claude Code shows the boundary. When one of its sub-agents hits a Fable 5 refusal, that sub-agent alone falls back to Opus, while the remainder of the session keeps running on Fable 5.